**Q: One service of ours runs Claude Sonnet 5.5 and another runs Claude Haiku 5.5. The Haiku one makes the model call an extraction tool on every request. Same migration to Claude Sonnet 5.6 for both?**

A: No. The Haiku service needs a step that the Sonnet 5.5 service doesn't have. Requiring the model to call a tool is forced tool use, and it returns an error on Claude Sonnet 5.6. Replace it with `auto` and strict tools. The step applies to Messages API code from Claude Haiku 5.5, Haiku 4.5, and Claude Sonnet 5, 4.6, 4.5 and 4. It isn't among the steps for migrating from Claude Sonnet 5.5. Once you use strict tools, also handle output that fails your schema.